Error handling for thinking-off requests on the Claude API should treat both off types alike. A Claude Sonnet 5.5 call with `"between_tools"` and `max` effort, for instance, is refused with text saying the effort level is not supported "when thinking is disabled," although `"disabled"` was never sent. That wording includes `"between_tools"`. Rejections involving either type share one form, a 400 response of type `invalid_request_error`.